`northcentralus` and `eastus2` are the two Azure regions that give the lowest latency for Claude's customer-managed encryption keys (CMEK) with Azure Key Vault. CMEK puts a key from your own vault to use in Claude Platform or Claude Enterprise. If several of your vaults could hold that key, one located in either of these regions is the choice to make for latency.